**I'm doing my first clinic intake next week and I'm nervous the client will ask me what they should do. I figured the client-intake skill in the claude-for-legal legal-clinic plugin would suggest advice I could give them right there. Won't it?**

No, the skill is written to avoid exactly that. Anthropic's legal-clinic client-intake skill, run as `/legal-clinic:client-intake`, lists giving advice during intake among the things it does not do. Its reasoning is: "Intake is gathering; advice comes after analysis and professor review."

So the order is fixed. During the interview, Claude helps collect and structure the client's information, starting from an open question about what brought them to the clinic. Afterward you analyze the case, your supervising professor reviews it, and advice comes only after both of those steps.